**Q: Two teams, two requests: developers want our private MCP servers from the Messages API, and analysts want them in claude.ai. One tunnel for both?**

Plan for two tunnels, because the kind you need follows from where Claude runs. The developers are served by an MCP tunnel on Claude Platform (research preview), which links a workspace to private Model Context Protocol (MCP) servers for use from the Messages API or Claude Managed Agents. The analysts work in claude.ai, which requires a separate MCP tunnel set up in Claude Enterprise. Treat that second tunnel as a distinct project: it comes with its own network requirements and its own security model, so check those independently of the Claude Platform ones.